A run with no background tasks, no system reminders sent to the model, and no MCP servers beyond those listed on the command line is what Claude Code 2.1.286 provides under one flag. In that mode, a timed-out shell command is stopped rather than shifted into the background. The command-line flag that produces this behavior, as changed in that release, is `--bare`.